**Q: I'm new to this. What's the first thing my desktop agent should do to support Agent Skills, and where should it look?**

Start with discovery: at session startup, your agent finds all available skills and loads their metadata. Which directories it scans depends on the agent's environment, but most locally-running agents scan at least two scopes.

The project-level scope is relative to the working directory and holds skills specific to one project or repository. The user-level scope is relative to the home directory and holds skills available across all of that user's projects. For example, `<project>/.agents/skills/` is a project-level location and `~/.agents/skills/` is a user-level one. Project-level skills may come from an untrusted repository, so consider loading them only when the user has marked the folder as trusted.